Ingrid added a small program to the configuration that her logistics company's bootstrap server, which returns settings to the app, delivers to Claude Desktop on 3P (third-party mode). Its line appeared above the message box for some planners but not for others.

The key involved, `sessionStatusLine` (since version 4.4212.0), is marked consent required. A value delivered by a bootstrap server applies only after the user approves it, unless machine-scoped device management set that server's address. A planner who has not approved the value gets no line.

Ingrid has several ways around the prompt. She can have machine-scoped device management set the bootstrap server's address. The `trustBootstrapDelivery` key overrides the default approval behavior. She can also deliver the value another way: one set in an MDM profile, the local configuration file or the Enterprise Admin Console needs no approval.